**Q: My understanding is that if I link Spotify to Claude, I have to link it again each time I open a new chat. Is that how it works?**

No. According to Anthropic's Claude changelog entry on everyday app connectors, "Once you connect a service, it's available in every conversation." A connector is the link between Claude and an outside service such as Spotify, and the condition is simply that you connect the service first. After that, it isn't tied to the chat in which you set it up. The same holds for the other everyday apps in that announcement, such as Instacart, AllTrails or Uber: once connected, each is available in all of your Claude conversations.